**`max_tokens` stops with pending tool calls**

A `stop_reason` of `max_tokens` overrides normal tool dispatch in the main loop of the Claude API orchestration-mode example (Anthropic Python SDK, `claude-opus-5-6`). If such a response contains `tool_use` blocks, none is executed, including calls to bash or to the Workflow tool that launches subagents. Each gets a `tool_result` reading "cut off at max_tokens, so not run" with `is_error` true, and the loop continues. The guard is the first `match` case, so it applies before any tool name is checked.

```python
match block.name:
    case _ if response.stop_reason == "max_tokens":
        output, is_error = "cut off at max_tokens, so not run", True
    case "Workflow":
        output, is_error = run_workflow(
            self.model, block.input.get("subtasks", [])
        )
    case "bash":
        output, is_error = handle_bash_block(block)
```